One call from Go code can produce as many as three attempts against the Claude API: the first try plus two more. That count comes from the Anthropic Go SDK's default retry behavior, which covers certain errors rather than every failure. The qualifying cases depend on the method, and they are narrower for some create methods, with `client.Beta.Agents.New()` as one example.